Sofia, a school office manager on a Claude Team plan, circulated a draft bell schedule that Claude had made in a chat. The final version is out, yet staff keep opening the old link and quoting the wrong times. She has been replying to each of them by hand.

The draft is a chat artifact, a legacy artifact made in a chat, which Team and Enterprise plans share through "Share & copy link." Sofia can withdraw it in two clicks. She opens the artifact and clicks "Share" in its upper right corner. The Artifact shared modal appears, and there she clicks "Unshare." This task is hers alone, because only the creator can unshare a legacy artifact and it can't be transferred to someone else.